An operator linking a grocery chain's inventory MCP server to Claude wants credentials created automatically at install time and a way to renew the server certificate later. She searches for a separate installer image and finds none.

With MCP tunnels on Claude Platform (research preview), the tool is the setup component: the `setup` binary shipped inside the `mcp-proxy` image, the same image that holds the routing proxy. Under programmatic access, the mode in which credentials are obtained through Workload Identity Federation, it runs alongside the proxy and cloudflared containers and provisions their credentials.

Its name depends on the deployment. In Helm it is the setup Job, a pre-install hook. In Compose it is the `setup` service, a Compose profile. For certificate renewal, the binary also provides the `renew-cert` command.